**Anthropic Java SDK: Maven and Gradle coordinates**

*Java coordinates for the Anthropic SDK? Need both Gradle and Maven, starting a Claude Managed Agents project.*

The group ID is `com.anthropic` and the artifact ID is `anthropic-java`. With Gradle, add version 3.27.0 as one dependency line:

```kotlin
implementation("com.anthropic:anthropic-java:3.27.0")
```

A Maven build declares the same three values in separate elements:

```xml
<dependency>
    <groupId>com.anthropic</groupId>
    <artifactId>anthropic-java</artifactId>
    <version>3.27.0</version>
</dependency>
```

Both forms pull in the same library, so choose whichever matches your build tool. Claude Managed Agents is in beta. One Java naming detail to expect once you configure an environment's networking: the `allowed_hosts` list is spelled `allowedHosts` in Java.